Priya runs infrastructure for a small logistics firm and has to fill in the CPU, memory and disk fields for a container that will run a shipment-tracking agent built on the Claude Agent SDK. She watched one idle instance, saw low memory use, and was tempted to set a tight limit.

For a self-hosted Claude Agent SDK deployment, a reasonable starting point is 1 GiB of RAM, 5 GiB of disk and 1 CPU per agent. Those numbers describe a freshly started instance only. Memory climbs as a session gets longer and as the agent uses more tools, so an idle reading understates what the agent will need later. Priya should size the container for the session lengths her dispatchers actually run and for the number of sessions running at once, treating the starting figures as a baseline to adjust.